**How would I check a single MCP tunnel image by hand, both signature and build provenance?**

Run two cosign commands (version 3 or later) against the digest, with identical identity flags. This example uses `tunnel-gateway` from the Claude Enterprise MCP tunnel stack:

```bash
REF=us-docker.pkg.dev/anthropic-public-registry/images/tunnel-gateway@<gateway-digest>
ID='^https://github\.com/anthropics/(mcp-gateway|tunnel)/\.github/workflows/publish\.yml@refs/heads/main$'
ISSUER=https://token.actions.githubusercontent.com

cosign verify --certificate-identity-regexp "$ID" --certificate-oidc-issuer "$ISSUER" "$REF"
cosign verify-attestation --type slsaprovenance1 \
  --certificate-identity-regexp "$ID" --certificate-oidc-issuer "$ISSUER" "$REF"
```

`cosign verify` handles the signature, and `cosign verify-attestation --type slsaprovenance1` handles the provenance. Replace `<gateway-digest>` with the value from the MCP tunnel releases page. The chart and `tunnel-client` need both commands too before you deploy. Should the signing identity change, that releases page lists the new value for `--certificate-identity-regexp`.